After a round of renaming on GitHub, a robotics startup's engineering manager, Sunita, wants to see which codebases Claude can change and which it can only read through one Claude Tag setup.

She calls Get Bundle Repositories in Anthropic's beta organization API, where a Bundle is the Claude Tag configuration that grants such access:

```
GET /v1/organizations/claude_tag/bundles/{bundle_id}/repositories
```

The response gives the GitHub repositories the Bundle grants Claude write access or read-only access to, by their current names, so renamed repositories appear under the new names. Two kinds of access are not returned: access to a personal account's repositories, and access that Claude's GitHub App cannot use now. Sunita should not treat a repository's absence as proof that the Bundle holds no access to it.